**Translating an access policy into Plugins API values**

Each policy for an organization-owned Claude Enterprise plugin maps to one value, listed here from most to least permissive:

- Members have it and cannot remove it: `required`
- Members have it and may remove it: `auto_install`
- Members can install it on request: `available`
- Members do not see it: `not_available`

Plugin objects and marketplace objects report a value as `organization_installation_preference` and `default_installation_preference` respectively, and the other fields are named `installation_preference`. Together these are the installation settings, which determine who can use the plugin.